**How to add tools to a growing Claude API agent**

Expanding the tool list of a Claude API agent can affect tool selection, request validation and the prompt cache. These steps cover each.

1. **Scan for duplicate names.** A name collision is one likely reason Claude never calls a tool, and an overly generic schema is the other. Give the new tool `input_examples`, sample inputs that show concretely what it is for.

2. **Write the description around timing.** Suppose an agent has one tool that searches orders and another that searches invoices. If Claude picks the first when the second was wanted, ambiguity is the probable cause. State when each should be used, as well as what it does.

3. **Declare the tool up front.** Prepending a tool to the tools array in the middle of a conversation breaks the cache. Include it from the first request with `defer_loading: true`, so that tool search brings it in inline.

4. **Leave something undeferred.** The error `At least one tool must have defer_loading=false` appears when all tools are deferred. Strip the field from at least one. The tool search tool itself should never be deferred.

5. **Review any regex in strict tools.** For a tool with `strict: true`, a `pattern` holding a lookahead, a lookbehind or broken syntax returns `Invalid regex in pattern field: ...`, so remove or repair those parts. Backreferences, word boundaries and large `{n,m}` ranges are examples of features behind `Unsupported regex feature in pattern field: ...`, which calls for a simpler pattern.